**Q: Doesn't every quota bump for Claude on Bedrock need Anthropic to sign off first? A teammate told me so.**

Your teammate is mistaken for increases within a set range. Claude in Amazon Bedrock (the Messages API on the `bedrock-mantle` endpoint) measures this quota in tokens per minute, abbreviated TPM. The default is 2 million input TPM. You can request as much as 5 million input TPM and 500,000 output TPM with no additional approval from Anthropic.

Keep token quotas separate from request limits in your planning. Requests per minute (RPM) are limited by AWS on the Bedrock side, and changes to RPM go through AWS Support.